**I've just inherited a ClickHouse Cloud setup and have no idea what lives where. Can Claude help me look around before I write any queries?**

It can, through the ClickHouse connector in the Claude marketplace. The connector lets you browse ClickHouse Cloud organizations, services, databases and table schemas in ordinary conversation. Six of its tools match these levels. For organizations there are `get_organizations` and `get_organization_details`. For services there are `get_services_list` and `get_service_details`. For the data itself there are `list_databases` and `list_tables`. You might begin by asking Claude which organizations and services exist, then move on to the databases, the tables and their schemas.